Fresh out of a coding bootcamp, Noor has been asked to get live audio out of her employer's Zoom calls. She has never worked with streaming media and wants to know what to read, and in what order.

The `zoom-rtms` skill in the partner-built Zoom plugin for Claude gives newcomers to Zoom Realtime Media Streams (RTMS) a four-step path. First comes Connection Architecture, which explains the two-phase WebSocket design. Second is the SDK Quickstart, recommended as the fastest way to receive media. Third is Manual WebSocket, which gives full protocol control without the SDK. Fourth is Media Types, covering audio, video, transcript, chat, and screen share.

Zoom provides SDK references for two languages: JavaScript at https://zoom.github.io/rtms/js/ and Python at https://zoom.github.io/rtms/py/. Noor reads the architecture page, then follows the SDK Quickstart as the quickest route to her first audio data.